"I only want it delegating to the two reviewers I tested," says Tobias, who maintains release tooling for a game studio. His agent on Claude Managed Agents can spawn session threads, and he does not want it making up its own helpers for them.

The control he needs is the optional `inline_agents` field in the subagents configuration (`BetaManagedAgentsMultiagentSubagentsEnabledParams`) of the beta Agents API. It determines whether the agent can define inline agents, which are unsaved agents that it creates when spawning a thread. The field defaults to enabled, so leaving it out permits them, and Tobias has to disable it explicitly.

One condition comes with that choice: if `inline_agents` is disabled, `predefined_agents` must name at least one agent. Each thread runs either an inline agent or a saved, predefined one, so Tobias lists his two reviewers in `predefined_agents`.